**Q: What arguments does the Python SDK want when the S3 bucket I'm registering for Enterprise Frontier Safeguards belongs to my customer?**

Pass three to `client.beta.organization.external_storage.create()`: a `display_name`, the customer's `user_profile_id`, and an `aws` `provider_config`.

```python
import anthropic

client = anthropic.Anthropic()

storage = client.beta.organization.external_storage.create(
    display_name="Example Co retention",
    user_profile_id="uprof_011CZkZCu8hGbp5mYRQgUmz9",
    provider_config={
        "type": "aws",
        "account_id": "444455556666",
        "bucket_name": "exampleco-claude-retention",
        "region": "us-east-1",
    },
)

print(f"id: {storage.id}")
print(f"status: {storage.status.type}")
```

The account ID, bucket name and region come from the customer. Keep `user_profile_id` in the call: it can't be added later, and without it other customers' data can land in the Enterprise Frontier Safeguards (EFS) bucket. The returned object exposes `storage.id` and `storage.status.type`.